Nadia, an engineering manager, tried out a daily error report for one afternoon to see whether she liked it. She does not want it firing every weekday after the trial ends. The Sentry triage quickstart in `anthropics/claude-quickstarts` is a scheduled Claude Managed Agents deployment, and its cron schedule lives on Anthropic's platform rather than in a process on her laptop. For a disposable evaluation like hers, one command removes everything:

```
uv run python teardown.py
```

The quickstart's `CLAUDE.md` covers the same concern in its last setup step, which tells Claude, "Do not leave the schedule active without asking." If Claude Code walks Nadia through the setup, it is instructed to ask her before the schedule is left running.